One path, `/v1/messages`, carries the data handling terms of Claude's Messages API, and no second endpoint is named alongside it. The Messages API is the way to prompt a Claude model directly and receive its response. Two statuses apply to this path. For zero data retention (ZDR), it is eligible, although restrictions apply to the models designated as Covered Models. For HIPAA readiness, it is eligible as well.